**Q: I assumed every idle plugin in Claude Code eventually lands under "Not used recently" in `/plugin`. My theme plugin has been there for months without moving. Bug?**

That's expected. The **Not used recently** header on the **Installed** tab of `/plugin` skips several kinds of plugin entirely. Plugins that include a theme, output style, monitor, or workflow never get it, since those are in use even though no invocation is tracked. Your theme plugin falls in that group.

The header also never appears for:

* plugins loaded with `--plugin-dir` or from a skills directory
* plugins enabled through managed settings or mounted from a seed directory
* plugins you marked as favorites